A build engineer wants Claude Code's worktrees set up by her own script, on a faster disk. Her script prints a friendly JSON status at the end, as her other hooks do, and she expects the cleanup script to report back the same way.

Worktree hooks follow their own rules. A `WorktreeCreate` command hook prints the worktree path on stdout, and Claude Code reads that output as the path, so JSON doesn't belong there. An HTTP `WorktreeCreate` hook does return JSON, with the path in `hookSpecificOutput.worktreePath`. If the hook fails or gives no path, creation fails.

`WorktreeRemove` communicates only through its exit code, and any JSON output is discarded. A non-zero exit code of any value makes the removal fail if the directory still exists afterward.